**Joining access to channels, then filling the gaps**

A report on what Claude can reach from each Slack channel is a join on IDs. Workspace attachments carry an `slws_` ID and extend to that workspace's channels, and channel attachments carry an `slch_` ID. The result isn't complete: Bundles that Claude Tag manages and channels that aren't set up go unlisted, which is why claude.ai must also be reviewed. The data for the join comes from List Bundles and each Bundle's targets in the beta, Enterprise-only Claude Tag API.